**Any downside to retaining a big tail, say twenty turns, after a Claude compaction summary? More verbatim history seems strictly better.**

The downside is lost space. With keep-tail compaction on the Claude API (beta, header `compact-2026-09-04`), only the messages before your cut point are summarized. The turns from the cut onward return to Claude at full length in the next request, with nothing shortened.

Each additional turn you retain therefore reduces the context room that the compaction frees. If those twenty turns make up most of the conversation, only a small older portion gets condensed and you recover little. Anthropic's example program keeps just the last two turns, where a turn is one `user` message plus its reply. No API parameter sets the number, so the balance between exact wording and freed room is yours to choose.